Brewery owners use a purchasing tool that sends Claude Sonnet 5.6 two files at once: a hop supplier's catalog and their own brew schedule. The developer joins the files with blank lines, so nothing in the Claude API prompt records which text came from where.

For multiple documents, current Claude models, including Claude 4.6 and later models and Claude Haiku 4.5, are best given a tagged structure for clarity. Each file is wrapped in `<document>` tags, with a `<source>` subtag (plus any other metadata) and a `<document_content>` subtag. The task follows the closing `</documents>` tag:

```xml
<documents>
  <document index="1">
    <source>hop_catalog.pdf</source>
    <document_content>
      {{HOP_CATALOG}}
    </document_content>
  </document>
  <document index="2">
    <source>brew_schedule.xlsx</source>
    <document_content>
      {{BREW_SCHEDULE}}
    </document_content>
  </document>
</documents>

Compare the catalog with the schedule and recommend what to order.
```